A small bakery owner has hired a freelance developer to take card payments both at the counter and through the shop's new ordering website. The developer has never worked with SumUp and wants help that covers both sides of the job.

The Claude plugin marketplace on claude.com lists a plugin called SumUp for this work. It provides skills for SumUp payment integrations across terminal and online checkout flows. Terminal flows are the in-person side, such as card readers, and online checkout flows are the web side. The plugin offers guided implementation for adding SumUp payment processing to apps, so the bakery's counter and website both fall within its scope. The developer asks Claude to help build a SumUp integration and follows the guidance for each flow.